Part of one customer's Anthropic commitment went toward Vercel, the place where that customer's coding agents run. Anthropic cited the case on September 23, 2026 as a customer spotlight for the Claude Marketplace, through which the spend was directed. The company in question was CodeRabbit.